The ClickUp plugin for Claude handles documents as well as tasks. Its page in the Claude marketplace on claude.com lists three document tools: `readDocument`, `updateDocumentPage` and `createDocumentOrPage`. Going by their names, these cover reading a document, updating a page of a document, and creating either a document or a page.